**Worked example: saving a report from an app, in a chat and in Claude Code**

Priya has an app from the connectors directory whose developer supports Claude's file transfers, a beta feature that has reached her Max plan. She types, "Get the Q3 report from my Finance folder." No special command is needed, and the save follows the permission she set for that connector tool.

In a Claude chat, the report is saved to that chat. Claude can open it, and Priya can open or download it there. It stays with the chat and is retained and deleted under Anthropic's data retention practices for consumer plans; Team and Enterprise plans have their own practices.

Making the same request in Claude Code on her laptop gives a different result. The file is stored on her computer, in a `connector-downloads` folder under `~/.claude/projects`, and Claude Code shows the path. To use it in her project, she asks Claude to copy it there. The copy matters because Claude Code deletes saved files after 30 days by default. Had she been in plan mode, nothing would have been saved.

She also requests an `.html` version of the report. Claude Code adds `.bin` or `.txt` to some file types, `.html` among them, so she renames the file to open it.

Her requests sit well inside the save limits of 500 MB per file and 10 files at a time, with five minutes for most files to download. She uses only apps she trusts, because a file from an app can include text written to mislead Claude.